**Where do I find the setup tool for MCP tunnels? I can't see a separate download for it.**

You already have it if you have the proxy image. For MCP tunnels on Claude Platform (in research preview), the setup component is a binary named `setup` that ships inside the `mcp-proxy` image. It is the tool that generates a tunnel's certificates and retrieves its token.

How you start it depends on your deployment. With Docker Compose, you invoke it yourself:

```bash
docker compose run --rm setup <subcommand>
```

Replace `<subcommand>` with `init` or `renew-cert`. In a Helm deployment, you can rely on the chart's hooks and CronJobs, which run the binary for you.